**Built-in `gh api` on Claude Code's self-hosted runner**

The built-in `gh api` arrived on the self-hosted runner in Claude Code 2.1.287. It supports REST only. It is for sessions that use Anthropic-managed git on macOS and Linux machines where the GitHub CLI is not installed. In 2.1.288 it was improved so that `--paginate` follows every page of a repository's lists.